`/plugin isn't available in this environment` is the message Claude Code gives when `/plugin` was typed somewhere it can't run. The `/plugin` command opens an interactive panel inside a running Claude Code session. Two examples of places that trigger the message are non-interactive mode, which you start with `claude -p`, and the Agent SDK.